**A queue bridge that strips too much**

Hana's team receives callbacks on a small public service that copies each event's contents onto an internal queue for the agent. After an outage, the agent resubscribed and had no idea where it had left off, because the bridge forwarded only the `data` field.

The Model Context Protocol Events Extension (SEP-3415, created 2026-10-05, status Final) puts a duty on such endpoints. A webhook endpoint MUST make `cursor` and `eventId` available to the consuming MCP client, by whatever channel it uses to forward events. The `cursor` is the resume position, and recovery on resubscribe works only if the client received and persisted it. Hana adds both fields to the queue message.

One exception needs handling. For an event type that does not support replay, the server MAY send this, and then no recovery point exists to persist:

```json
{ "cursor": null }
```